Anthropic's Java, Ruby and Go SDKs for the Claude API each reached a first stable release in 2025. The Java SDK moved from beta to stable on March 31, 2025. The Ruby SDK launched in beta on April 9, 2025 and became stable on May 21, 2025. The Go SDK moved from alpha to beta on March 31, 2025 and became stable on May 22, 2025.